Merging an RNA-only dataset, an ATAC-only dataset and a dataset with both measurements calls for marking what each cell has. The absent modality should be left missing or NaN, whichever one it is, and cells carrying both RNA and ATAC get the label `'paired'` in `mdata.obs['modality']`. Anthropic's bio-research plugin states in its scvi-tools skill that such partial data is handled automatically at training time by MultiVI.

```python
mdata.obs['modality'] = 'paired'  # For cells with both
# For RNA-only cells, ATAC data should be missing/NaN
# For ATAC-only cells, RNA data should be missing/NaN
```